**Worked example: building full URLs for two Zoom Video SDK reports**

Suppose a developer wants the telephone report and the operation logs report from the Zoom Video SDK API. The partner-built Zoom plugin for Claude, kept in the anthropics/knowledge-work-plugins repository, has the needed paths in `video-sdk-api.md` within its rest-api skill.

Step one is the shared part of the address. The base URL is `https://api.zoom.us/v2`, and the five operations grouped under the tag Video SDK Reports all continue with `/videosdk/report/`. The method needs no decision, since each of the five is a GET request.

Step two is the last segment. The available choices are `cloud_recording`, `daily`, `operationlogs`, `telephone` and `webhook_logs`. The telephone report uses `telephone`. The operation logs report uses `operationlogs`, which must be typed without an underscore even though `cloud_recording` and `webhook_logs` have one.

Joining the parts gives two requests:

```
GET https://api.zoom.us/v2/videosdk/report/telephone
GET https://api.zoom.us/v2/videosdk/report/operationlogs
```

Step three is to note the operation IDs, the names listed for these operations. The telephone request is `vsdkReportTelephone`, and the operation logs request is `vsdkReportOperationLogs`.

Before writing the integration, the developer still has to look up authentication and scopes. The file points to `authentication.md` for authentication details and says to check the API Hub operation page for each operation's exact scopes. It is meant for endpoint discovery and inventory, while the skill's `../examples/` directory is for orchestration patterns and is not the canonical place for path names.